The delete request for a customer's user profile on Claude Platform, used when a platform offboards an Enterprise Frontier Safeguards (EFS) customer, has two preconditions. The API refuses it until every workspace linked to the user profile is archived. If a bucket was attached, the platform must also wait 3 hours after archiving, because the API keeps refusing the delete until then.